An agent's `version` attribute in the Anthropic Terraform provider tracks the published versions of a Claude Managed Agents agent. It begins at 1 and increases with each apply that changes the agent, because every change publishes a new version. What a session runs depends on how it refers to the agent. Naming just the agent's ID gives the session the latest version, and naming a version along with the ID keeps the session on that version.